`skills/oauth/references/granular-scopes.md` is a reference file in the OAuth skill of the Zoom plugin, which lives under `partner-built/zoom-plugin` in Anthropic's knowledge-work-plugins GitHub repository. The file is titled "Granular OAuth Scopes" and consists of tables that pair each Zoom API endpoint with the granular OAuth scopes listed for it. Its content is drawn from Zoom's developer documentation page on granular OAuth scopes, `https://developers.zoom.us/docs/integrations/oauth-scopes-granular/`.